**Decision guide: builder or direct arguments for a Claude Messages API request?**

The language of your Anthropic SDK settles which style a first request takes.

*Writing Java or Rust? Build a params object.* Assemble a `MessageCreateParams`, close the chain with `.build()`, and hand the result to `client.messages().create(params)`. The parentheses after `messages` matter, because it is a method in both SDKs. In Java, the entire exchange fits inside `static void main()` of `QuickStart.java` (JDK 25 or later):

```java
var client = AnthropicOkHttpClient.fromEnv();
var params = MessageCreateParams.builder()
    .model(Model.CLAUDE_OPUS_5_6)
    .maxTokens(1000)
    .addUserMessage("List three chess openings.")
    .build();
Message message = client.messages().create(params);
```

Java puts the user turn, the message holding your question, on the builder with `.addUserMessage`. Rust makes it a separate value first, `let question = MessageParam::user("List three chess openings.");`, and attaches it with `.messages([question])`.

*Writing PHP? Pass named arguments.* No builder is involved, and `messages` is a property of the client:

```php
$client = new Client();
$message = $client->messages->create(
    model: Model::CLAUDE_OPUS_5_6,
    maxTokens: 1000,
    messages: [['role' => 'user', 'content' => 'List three chess openings.']],
);
```

*Writing Ruby? Pass the arguments in the call as well.*

```ruby
client = Anthropic::Client.new
message = client.messages.create(
  model: Anthropic::Model::CLAUDE_OPUS_5_6,
  max_tokens: 1000,
  messages: [{role: "user", content: "List three chess openings."}]
)
```

In PHP and Ruby, the user turn is an entry in a list, with `role` set to `user` and a `content` string. PHP writes the keys as strings in an array, and Ruby uses symbol keys in a hash. All three samples select Claude Opus 5.6 with a limit of 1000 tokens, written `maxTokens` in Java and PHP and `max_tokens` in Ruby.